The built-in browser in Claude Desktop on third-party (3P) is off by default. Once it is turned on, it adds a Browser pane to the app, and that pane is where people sign in to sites. Admins control whether it is on. Anthropic's Sep 17, 2026 changelog entry describes Claude Desktop on third-party (3P) as sending model inference through a provider the organization configures.